**Separating the scratch work from the summary**

Elena builds a genealogy research assistant on the Claude API. Her summarizing prompt asks Claude to reason inside `<think>...</think>` tags first, and now that reasoning ends up in the text she saves as conversation memory. She wants the clean summary, with the reasoning available separately.

The Claude Cookbook recipe "Session memory compaction" (January 2026) provides a Python helper for this, `remove_thinking_blocks(text)`:

```python
def remove_thinking_blocks(text: str) -> tuple[str, str]:
    """Remove <think>...</think> blocks from the text."""
    import re
    matches = re.findall(r"<think>.*?</think>", text, flags=re.DOTALL)
    cleaned = re.sub(r"<think>.*?</think>\s*", "", text, flags=re.DOTALL).strip()
    return cleaned, "".join(matches)
```

The `re.sub` call deletes each block together with the whitespace after it, and `re.DOTALL` lets a match span several lines. The function returns a tuple: the cleaned text first, then all removed blocks joined into one string. Elena stores the first value as her summary.